# The Audit Step in Anthropic's Single Agent Loop Kit

Anthropic's single-agent-loop-kit (GitHub repository anthropics/single-agent-loop-kit) is a starter kit for moving a multi-agent system toward one agent loop that loads skills and tools on demand. Its skill begins with Step 0, the Audit, written in `skill/steps/00-audit.md`. The step instructs Claude to locate every agent, record what it is and assign it a verdict. The code stays untouched throughout.

For the audit, a subagent is anything that has its own system prompt and its own model loop or context, and that another agent or a router calls. The places to search are prompt files and prompt strings along with the code that sends them, agent classes, graph nodes, handoff or delegate tools, "agents as tools", and agents exposed to the main agent through MCP.

Whatever sits in front of the subagents is also inventoried, whether it is a router, orchestrator, intent classifier or planner. It receives the verdict `main`, since it turns into the single loop. According to the kit, its prompt is usually the longest in the system and carries the rules that every team added. The audit also notes the glue: code that chooses which agent runs, passes context between agents and stitches their answers together. Most of that glue disappears as subagents fold.

Five verdicts exist: `main`, `fold`, `merge:<other>`, `as-tool` and `keep`. The default is `fold`. It fits a subagent that amounts to a prompt (a procedure or domain knowledge) plus some API calls, when nothing about its work needs a separate context. A folded subagent becomes a skill, tools, or both inside the main agent.